Remote-managed settings in Claude Code began handling invalid entries differently in version 2.1.169. When a payload contains an invalid entry, the remaining valid policies are applied and the validation error is surfaced; before, the whole payload was silently dropped. That release also adjusted the "CLAUDE.md is too long" warning, whose threshold now scales with the model's context window.